Prompt caching and token counting on Claude Platform solve different problems. Prompt caching stores prompt prefixes, the opening portions that repeat from request to request, to reduce cost and latency on repeated prompts. Token counting, available as `messages/count_tokens`, estimates how many input tokens a prompt contains before it is sent. That estimate helps keep the prompt within the model's context window and the request within the limits of the usage tier. Counting performs no caching, which occurs only when a message is created.